A developer building an inventory-forecasting agent for a grocery chain adds a credential to `.env`, restarts the container and finds that the server behaves as if the value didn't exist.

Two things are going on in the Docker Compose stack of self-hosted Claude Managed Agents. First, the server container receives only the variables named in the `environment:` list of the `cma-server` service in `docker-compose.yml`. A value in `.env` whose name is missing from that list never reaches the server. Second, a restart doesn't reread `.env`.

To pass a new variable, he does the following:

1. Adds the variable's name to the `environment:` list of the `cma-server` service.
2. Sets its value in `.env`.
3. Runs the command below instead of a restart.

```bash
docker compose up -d
```